**Injected instructions in content read by a Claude Code subagent**

Content that a subagent reads while doing delegated work can carry planted instructions, an attack known as indirect prompt injection. Claude Code strengthened its defenses along that path on July 14, 2026. The change shipped in release 2.1.210, and the part of Claude Code that was hardened was the Agent tool.